**Chat to set up on-call** is a button on the Claude Tag on-call setup page at `claude.ai/oncall`, on the Team and Enterprise plans. It is an alternative to working through the page's setup cards, which cover things like monitoring tools, repositories, and Slack channels. After the button is clicked, Claude asks how the team runs incidents and then sets up the on-call from the answers.